Once a query on Allium's blockchain data goes past a single-table lookup, the Allium plugin in the Claude marketplace has an agent intended for it. USD pricing, multi-chain logic, window functions, common table expressions (CTEs) and joins are among the cases its description names. Whether the SQL must be written, debugged or optimized, the agent to use is `sql-expert`.